User OAuth and Device Flow are the Zoom OAuth flows that issue two tokens, as the oauth skill of the partner-built Zoom plugin describes them in Anthropic's knowledge-work-plugins repository. One is an access token valid for 1 hour. The other is a refresh token that commonly lasts about 90 days, a figure the skill treats as changeable. For both flows, the strategy is to use the refresh token to get a new access token.